**Full-screen experiences versus virtual camera overlays in Zoom Apps**

To place an overlay on a virtual camera in a Zoom App, the call to make is `runRenderingContext({ view: 'camera' })`, and the resulting type is known as camera mode. To build a full-screen experience on the Layers API instead, a developer pairs `runRenderingContext` with `drawParticipant`, producing what is called an immersive app. Both definitions come from the Zoom plugin's In-Meeting Apps guide in Anthropic's `knowledge-work-plugins` repository. Its Layers sample starts immersive mode this way:

```javascript
await zoomSdk.runRenderingContext({
  view: 'immersive'
});
```